**Bedrock credentials without static keys on EKS, ECS, or EC2**

A Claude apps gateway hosted on AWS can call Amazon Bedrock with only `auth: {}` in its `gateway.yaml` upstream, once an IAM role holding the Bedrock permissions is attached. ECS takes the role on the task definition, and EC2 takes it on the instance profile. On EKS the role also needs a trust policy for the cluster's OIDC provider, limited to the gateway's service account, and that account carries the annotation below. The EKS arrangement is called IRSA.

```yaml
eks.amazonaws.com/role-arn: arn:aws:iam::<acct>:role/claude-gateway
```